**Q: What does "Efs" stand for in type names like `BetaUserProfileEfsProgram`?**

It refers to Enterprise Frontier Safeguards, a program under which Anthropic approves the entity that a user profile represents and may approve any of the program's features. In the beta User Profiles API on platform.claude.com, `BetaUserProfileEfsProgram` gives a profile's standing in that program through two fields:

```
features: map[BetaUserProfileEfsFeature]
status: BetaUserProfileProgramStatus
```

Each `BetaUserProfileEfsFeature` object in the `features` map is one feature of Enterprise Frontier Safeguards, keyed by feature. The `status` field carries Anthropic's decision on the entity itself. An `active` status does not mean that any one feature is approved, so the feature you need must be read in `features`.